Every trial request that Aiko wrote for her data-cleaning Agent Skill sounds like Aiko: a full sentence, an exact path, a polite tone. Her sales colleagues write nothing like that, and she cannot tell whether the skill will cope with them.

Test prompts in Agent Skills evals (structured tests of a skill's output) should vary in phrasing, level of detail and formality, since one aim of evals is learning whether the skill works reliably across varied prompts. Some should be casual, such as "hey can you clean up this csv". Others should be precise, such as "Parse the CSV at data/input.csv, drop rows where column B is null, and write the result to data/output.csv".

Aiko can keep one of her exact requests, rewrite another as a quick lowercase message, and store both as `prompt` values in `evals/evals.json` within the skill directory.